**I own our Claude budget. Will the member caps we already set keep Claude Tag spending in check?**

They won't cover channel usage. When members tag @Claude in a Slack channel, that Claude Tag usage is billed to the organization rather than to individual seats, so it does not fall under member caps.

Claude Tag carries its own limits, both organization-wide and per channel, with admin alerts at 75% and 95%. As the spend owner, set those alongside your existing caps and keep them in your review.

Direct messages and the assistant panel are the exception: usage there counts against the member's own seat and its limits instead of the Claude Tag balance. Claude Tag is in beta on the Team and Enterprise plans.